Max plan subscribers were first in line for a rollout that Anthropic said, on July 7, 2026, it was carrying out over several weeks. "The Max plan comes first, and more plans follow," the changelog entry on claude.com read. What was being rolled out, under a Beta label, was Claude Cowork on web and mobile.